An AI agent using a skill needs the information for the job at hand and nothing about the process of building the skill, setting it up or testing it. User-facing documentation falls outside that need as well. For this reason a Claude skill should not gain files such as CHANGELOG.md, QUICK_REFERENCE.md, INSTALLATION_GUIDE.md or README.md; creating additional documentation files "just adds clutter and confusion." The quotation and the rule, that only essential files directly supporting functionality be included, come from skill-creator in the financial-analysis plugin of the anthropics/financial-services repository.